Fatima is worn out from promoting Claude Code on her QA automation team. She drafts polished write-ups of each success, answers the same question in five separate direct messages, and fills the weekly thread with her own examples.

The Claude Code champion kit has a lighter practice for each of these. For wins and prompts, she should capture them in the moment with a screenshot and one or two sentences, and avoid turning them into formal write-ups. For questions, she should answer publicly once in a shared channel, then link back to that answer whenever the question recurs. For the weekly show-and-tell thread, her part is to post the opening prompt, and the team supplies the content. Working this way keeps the champion role, helping colleagues adopt Claude Code, sustainable within a normal week.